A cleanup script at a moving company drops the whole namespace whenever a chart fails to install. Today the failing chart is the one meant to connect Claude to the crew-scheduling server, and Helm reports a hook error.

Skip the script for a Claude Enterprise MCP tunnel. The `mcp-tunnel` Secret can hold a certificate authority (CA) that is already on the tunnel, so don't delete that Secret or its namespace.

Read the setup Job's log to see what went wrong:

```bash
kubectl -n mcp-tunnel logs job/mcp-tunnel-setup
```

Look up the message among the setup errors and correct it. Then run setup again, following the instructions for that procedure, which say when `helm uninstall` is the right move. If the install has another install name, substitute it for `mcp-tunnel`.